**Decision guide: which effort level fits a Claude Opus 4.8 workload?**

Effort is the Claude API parameter that trades Claude's capability against token spend, speed, and cost. These questions lead to a starting level for Claude Opus 4.8. Experimenting with other levels afterward tunes token usage and intelligence further.

*Is the workload coding or agentic?* Begin at `xhigh`. Extra high effort is the best setting for most coding and agentic use cases on Claude Opus 4.8.

*Does quality depend on the model's intelligence?* Treat `high` as the floor for most such use cases. It balances token usage against intelligence.

*Is the task especially demanding of intelligence?* Test `max`. Claude Opus 4.8 can perform better at this level in some use cases, but the additional tokens might bring diminishing returns, and the setting is sometimes prone to overthinking.

*Is cost the main constraint?* Choose `medium` when reducing token usage is worth some loss of intelligence.

*Is the task short and scoped, or latency-sensitive without being intelligence-sensitive?* Those are the cases to reserve `low` for.

Choosing `xhigh` or `max` brings a second decision, about the max output token budget. Claude Opus 4.8 needs room at these levels to think and act across its tool calls and its subagents (the additional agents it spawns to handle work). Set the budget large: 64k tokens is the starting point, and you tune from there.